**Claude Code's own cleanup under Claude Desktop on 3P**

Claude Code's own cleanup keeps running even when the retention keys of Claude Desktop on third-party (3P), such as `codeSessionRetentionDays`, are set to keep a user's sessions. It deletes some of Claude Code's older files, such as checkpoints and large tool outputs. If Claude Code managed settings set `cleanupPeriodDays`, the cleanup also deletes Code session conversations older than that number of days. Other Claude Code settings can put an age limit on those conversations too, such as `desktopSessionCleanupPeriodDays` in user or managed settings.